Did the compiler skip a policy clause, or add one? The Claude Cookbook's Python content moderation notebook ("Content policy enforcement with Claude") answers with set subtraction against a hand-written reference called the golden ruleset. Its run printed `missing vs golden: none · extra: none`. For reproducible results between runs, later steps keep using the golden rules (`active = golden`), though you may substitute the Claude-compiled ruleset, `compiled`. Here `g_refs` and `c_refs` are the golden and compiled sets of each rule's clause identifier, `policy_ref`.

```python
print(
    "missing vs golden:",
    sorted(g_refs - c_refs) or "none",
    "· extra:",
    sorted(c_refs - g_refs) or "none",
)
```